**I was reading through Anthropic's canvas-design skill and got confused. It quotes the user complaining that the art isn't good enough, but at that point nobody has seen anything yet. Is Claude meant to wait until I actually give that feedback?**

Claude isn't told to wait. In its "FINAL STEP", the canvas-design skill in the anthropics/skills repository presents the feedback as already given. It tells Claude that the user has "ALREADY said" that the work "isn't perfect enough" and that it must be pristine, a masterpiece of craftsmanship, "as if it were about to be displayed in a museum." That critique is written into the skill's own instructions, and it sets up the refinement pass that follows, in which Claude goes back to the code and polishes the piece.